Aisha generated an MCP (Model Context Protocol) server from her logistics company's OpenAPI specification. The generator pasted pages of endpoint documentation into every tool's description, with the important usage notes near the bottom. She wants to know how much of that text Claude Code actually keeps.

There is a fixed ceiling. Claude Code 2.1.84 (March 26, 2026) capped MCP tool descriptions and server instructions at 2KB to prevent OpenAPI-generated servers from bloating context. The cap covers both kinds of text: the descriptions of tools and the instructions that the server provides. Aisha should edit her generator's output so that descriptions and server instructions fit within 2KB, keeping the guidance on when and how to call a tool and dropping the rest. For people who simply use such a server in Claude Code, the cap limits how much context its descriptions consume.